At 150K input tokens, by default, the Claude API can start replacing the work of client-side summarizing: it summarizes the earlier part of a long conversation on the server, with no separate request from the application. The 150K figure is the default trigger. The feature that does this is called compaction; it is in beta, must be enabled in the request, and works on Fable / Mythos 5/5.1/5.2, Opus 4.6+ and Sonnet 4.6+.